**Q: One Managed Agents session is still going. Do I need to wait before starting the next task?**

There's no need to wait, because Claude Managed Agents sessions can run in parallel. A session is an individual agent run started from your application. Start a second one while the first is in progress and you have two sessions in two containers, working on two separate tasks. On a Kanban board where moving a ticket into "in progress" creates a session, for example, you can drag a second ticket over while Claude is still busy with the first, and both tasks proceed at the same time.